**The `env` field for MCP server credentials (Claude Agent SDK)**

`env` is the field in an MCP (Model Context Protocol) server configuration that passes API keys, tokens and other credentials to the server as environment variables. It matters because most MCP servers require authentication to access external services. In the TypeScript Claude Agent SDK it appears next to `command` and `args`:

```typescript
const options = {
  mcpServers: {
    "api-server": {
      command: "npx",
      args: ["-y", "<MCP_SERVER_PACKAGE>"],
      env: {
        API_KEY: process.env.API_KEY
      }
    }
  },
  allowedTools: ["mcp__api-server__*"]
};
```

The Python equivalent is `"env": {"API_KEY": os.environ["API_KEY"]}`.